**Q: I'm new to Anthropic's small-business plugin. After I choose my Canva designs in canva-creator, who writes the words, and do I get a chance to fix them?**

Claude drafts them in Stage 4 of the canva-creator skill, the copy drafting stage. Each social row on your posting calendar (Instagram, Facebook, X or LinkedIn) gets a caption, and each email row gets a full email. Both appear inline below the row they belong to.

You then reach Checkpoint 3, where the skill asks: "Any captions or emails to rewrite? Flag the date and what to change." Name the date and the edit, and the skill iterates until you approve the copy.